During code review at a subtitling service, a colleague flags a line in an instruction file. It points Claude at a timing script under `/skills/skill_01AbCdEfGhIjKlMnOpQrStUv/`, because the author assumed that the upload's ID doubles as its folder.

Agent Skills on the Claude API are laid out by name. When a Messages API request lists Skills in `container`, their files are copied into the code execution container at `/skills/{skill-name}/`. The `skill_01...` ID identifies a custom Skill in the request's `skill_id` field and plays no part in the path.

For a custom Skill, the directory is the `name` from the `SKILL.md` frontmatter. If that file says `name: subtitle-timing`, the files land in `/skills/subtitle-timing/`, and the flagged line should say so. An Anthropic pre-built Skill follows the same rule with its own name: the PowerPoint Skill, `pptx`, is found at `/skills/pptx/`.